**My server already returns `new Response(stream.toReadableStream())` for a Claude stream. I'm a backend person, so what do I do with that response on the client side?**

Rebuild the stream with `MessageStream`, a class in the Claude TypeScript SDK. It takes the response body and gives you `.on("text")` for text deltas and `finalMessage()` for the complete message. The browser needs no API key for this.

```typescript
import { MessageStream } from "@anthropic-ai/sdk/lib/MessageStream";

const res = await fetch("/chat"); // your own server route
const stream = MessageStream.fromReadableStream(res.body!);

stream.on("text", (text) => console.log(text));
const message = await stream.finalMessage();
```

The rebuilt stream receives everything the server relayed, thinking and tool calls included. If those should stay away from users, the fix belongs on the server: send only the text.